HCLTech became a Global Premier Partner in the Claude Partner Network under a partnership that Anthropic announced on October 21, 2026. Global Premier Partner is the network's top tier. The announcement described HCLTech as a global technology company and said it would bring Claude into the solutions it provides for banks, hospitals, telecom companies, and manufacturers.